Hannah supports the analysts at an investment firm and wants them always to have Anthropic's latest finance plugins, without editing a commit hash after every release. Claude Desktop on 3P allows this for four Anthropic plugin marketplaces: `anthropics/knowledge-work-plugins`, `anthropics/financial-services`, `anthropics/claude-for-legal`, and `anthropics/life-sciences`.

A pin fixes the version that devices get, and public repositories normally need one to install automatically. For a `github` entry with one of these four `repo` values, the pin is optional as long as the entry has no `ref`:

```json
{
  "source": "github",
  "repo": "anthropics/financial-services",
  "installationPreference": "auto_install"
}
```

Every device then follows the newest version that Anthropic publishes. If Hannah puts a branch or tag in `ref`, the exemption ends and the entry needs a full commit SHA instead. `anthropics/claude-plugins-official` isn't among the four and always needs a full commit SHA.